Claude can help prepare for a coffee chat as a follow-up to a career plan it has built. Told that the user is meeting, for example, a product manager from a music streaming company next week, Claude researches that company's product philosophy and competitive positioning. It then creates a prep sheet containing questions that help the user understand the company's challenges, along with the parts of the user's background that are important to highlight.